Model switching on overload in Claude Desktop on third-party (3P) 20.10192.0 or later starts when the provider reports that a model is overloaded, returns a server error, or says the model doesn't exist or isn't allowed. It applies to a run of a scheduled task, to a project chat, and to the other chats and tasks of a project that has a project chat. That work continues on another model from the configured list. All other chats and tasks, and Code sessions, keep the model they were using.